Next week a trainee science teacher teaches a topic for the first time. She knows the content, but she has no sense yet of where pupils go wrong, when in the unit that happens, or what to say when it does.

In the Oak National Academy plugin for Claude, `find-misconceptions` answers that kind of question. It surfaces the pupil misconceptions that Oak has documented for a topic. Each misconception comes paired with two further pieces: where it surfaces in the teaching sequence, and a concrete teacher response. That pairing tells her both when to expect the difficulty and how she might reply to it.

The item is meant for questions such as what pupils get wrong, so she can name her topic and ask Claude exactly that. What it returns is drawn from Oak's documented misconceptions for the topic.